**Q: Before I overwrite a KMS key's policy, is there anything to add so that Anthropic doesn't lose the ability to decrypt what the key already protects?**

Yes. When you replace the policy on an AWS KMS key that already protects data under Claude's customer-managed encryption keys (CMEK), add this statement so that Anthropic can still decrypt that data:

```json
{
  "Sid": "AllowAnthropicCMEKDecryptExistingData",
  "Effect": "Allow",
  "Principal": {
    "AWS": "arn:aws:iam::915198916910:role/anthropic-cmek-client-us"
  },
  "Action": "kms:Decrypt",
  "Resource": "*",
  "Condition": {
    "StringEquals": {
      "kms:EncryptionContext:anthropic:compartment_uuid": ["<COMPARTMENT_UUID>"]
    }
  }
}
```

It allows Anthropic's role the `kms:Decrypt` action. In the `StringEquals` condition, list the compartment ID of every workspace the key is or was attached to. Workspaces that used the key in the past belong in the list along with the current ones.